**Q: Ran `az ad app create` for the Claude API audience. Done?**

Not yet. Registering the token audience in Microsoft Entra ID for Workload Identity Federation (WIF) to the Claude API takes three Azure CLI commands, and you have run the first:

```bash
APP_ID=$(az ad app create --display-name claude-api-federation --query appId -o tsv)

az ad app update --id "$APP_ID" \
  --identifier-uris "api://$APP_ID" \
  --set api.requestedAccessTokenVersion=2

az ad sp create --id "$APP_ID"
```

The first command creates the app registration and stores its ID in `APP_ID`. The update sets the `api://<APP_ID>` identifier URI and requests v2.0 access tokens. The last command creates the service principal, which makes the audience resolve in your tenant. Entra issues tokens only for an audience that has both the app registration and its service principal.